The founder of a small design studio owns one slide deck, some meeting notes in Notion and strong opinions about how the studio should sound. She wonders whether that mixture is usable. The guideline-generation skill in Tribe AI's Brand Voice plugin for Claude Cowork accepts any combination of four inputs.

The first is a discovery report from the plugin's discover-brand skill, which arrives structured and pre-triaged. The second is brand documents in PDF, PPTX, DOCX, MD or TXT format, either uploaded or taken from connected platforms. The third is conversation transcripts from Gong, Granola, manual uploads or Notion meeting notes. The fourth is direct user input about brand voice and values.

Her PPTX deck counts as a brand document, her Notion notes count as transcripts, and her own description of the studio counts as direct input. All three can go in together.